**Default state of dynamic workflows on a self-hosted server**

The dynamic workflows setting on a self-hosted Claude Managed Agents server defaults to on. This beta feature has an agent write a script that starts many agents, and that agent-written code runs outside a sandbox. Keep the default only if your organization accepts such code. There are three reasons to adjust the feature: you need to limit what one task can spend on model requests, you have background work to stop, or you don't allow agent-written code to run outside a sandbox.